**Q: I'm fairly new to Claude plugins and was looking at Image Generator by MegaScenes. It has a "Verified" label. Am I right that this means Anthropic has confirmed who the developer is?**

Yes, that is what the label means. Image Generator is listed in the Claude plugin marketplace under the Verified developer tier, and the marketplace defines the tier this way: "Verified plugins come from developers whose identity Anthropic has verified." For this plugin the developer is MegaScenes, so the label tells you that Anthropic has verified MegaScenes' identity. Note what the definition covers: it is a statement about who the developer is. The plugin itself is made by MegaScenes.